Message threads are a beta feature of the Claude API that lets the API keep a conversation, so each later request sends only the new messages. A thread is best-effort and short-lived. Applications should plan for it to expire 5 minutes after the last response that the API stored. Every thread is deleted by the API no more than 1 hour after its last use.